A public library's reading-recommendation agent opens catalog links to pull book descriptions. Many links work, yet those that forward the reader to a publisher's site return errors, although the catalog's host is on the tool's approved list.

In Claude Managed Agents, organization domain restrictions (part of the web settings on the Console's **Capabilities** page, `https://platform.claude.com/settings/capabilities`) and the tool's own `allowed_domains` or `blocked_domains` list apply together. `web_fetch` returns an error result when either list excludes the requested URL or any URL that a redirect leads to. `web_search` follows the same joint rule and returns only results that both lists allow.

The developer should trace where the failing links land, then check the publisher's host against both lists. Adding it to the tool's `allowed_domains` helps only if the organization's list permits that host as well.